**Our conventions live in plugins now, but people who open Claude Code in an unfamiliar package have no idea which plugin to use. Can it tell them automatically?**

Yes, with a `SessionStart` hook. Whatever plain text that hook prints to stdout, Claude Code adds to Claude's context before the first prompt, so you can use it to deliver a recommendation.

Write a script that does three things:

1. Read the launch directory from the hook input.
2. Look that directory up in a path-to-plugin map that you commit to the repository.
3. Print the recommendation.

Claude can then relay it in its first reply, and the teammate learns which plugin the owners of that part of the monorepo maintain.